Error handling that sends every 403 on a delete down a "missing scope" path will misdiagnose some Claude Compliance API failures. An organization's compliance settings can block removal of a project in the new projects experience (`DELETE /v1/compliance/apps/projects/{project_id}`) or of one of its files (`DELETE /v1/compliance/apps/chats/files/{claude_file_id}`). A check written against the project delete's message will not fit the file delete's wording. The field to branch on is `error.details.error_code`.